`"allowed_callers": ["direct"]` is the setting that disables dynamic filtering on Claude's web fetch tool, which retrieves webpages and PDF documents. Dynamic filtering lets Claude write and run code that trims fetched content, reducing token consumption. It is also why `web_fetch_20260209` and later versions are not eligible by default for Legacy ZDR or EFS ZDR, two forms of zero data retention. The property sits on the tool entry in a Messages API request:

```json
{
  "type": "web_fetch_20260209",
  "name": "web_fetch",
  "allowed_callers": ["direct"]
}
```